**The `req_` string worth saving from a failed call**

Among the contents of a Claude Managed Agents (beta) error body is a string such as `req_011CRv1W3XQ8XpFikNYG7RnE`. Error-handling code that keeps only the status and message loses it, and it is the piece that allows Anthropic to follow the call from one end to the other. Any issue report sent to Anthropic should quote that string. It is found at the top level of the JSON error response, under the key `request_id`.